**Does the Claude Enterprise plugin list return just IDs and names, or can I see what each plugin bundles and whether it was scanned?**

It returns much more. A Plugins API list response has a `data` array of plugin objects and a `next_page` token. Every object has `"type": "plugin"` and an `id` prefixed `plugin_`.

The bundled pieces are in `components`, where each entry has a `type` (such as `skill` or `mcp_server`), a `name` and a `description`. Scan results are in `content_scan`, which holds `status`, `assessment` and `reason`.

The remaining fields are these:

- Labels: `name`, `display_name`, `description`
- Versions: `served_version_id`, `served_version_pinned`, `latest_version_id`, `manifest_version`
- Origin: `owner`, `marketplace_id`, `created_by`
- Installation: `organization_installation_preference`, `organization_installation_preference_inherited`
- Other: `reach`, `created_at`, `updated_at`